To label a download button, a print shop's ordering site fetches each brochure Claude made, writes it to a temporary folder and measures it there. All the developer wants is text such as a name followed by a size.

The Files API returns those details as metadata. The brochures come from an Agent Skill (Anthropic's `pdf` Skill, run through the code execution tool), and the Claude Messages API response gives each one a `file_id` inside the code-execution tool result blocks. Pass that ID to `retrieve_metadata` in the Python SDK:

```python
file_info = client.files.retrieve_metadata(file_id=file_id)
label = f"{file_info.filename} ({file_info.size_bytes} bytes)"
```

The `filename` field holds the file's name, and `size_bytes` holds its size in bytes. Fetching the actual content is a separate call, `client.files.download(file_id=file_id)`, which the site can make when a customer clicks.